A solar-installer quoting tool switched its workspace to different storage last week. A developer now has a pull request open that strips Anthropic's permissions from the old bucket, reasoning that nothing points there anymore.

That change shouldn't merge. Under Enterprise Frontier Safeguards (EFS), in beta, a customer-owned bucket that at least one workspace used before and none uses now is **Draining** in the Claude Console; for Amazon S3, the Admin API's `status.type` is `draining`. In this state the organization has to keep the bucket and also keep Anthropic's access to it.

Anthropic continues to check a **Draining** bucket once a day. The label offers no warning of trouble, because it stays **Draining** after a failed check. Anthropic usually still sends an email about the failure.